**Fields in `document_integrity` besides the result? (claude-for-manufacturing geometry estimate)**

Alongside `result` and `detail`, the object holds the evidence for its check on unrequested geometry: `bodies_before` and `bodies_after` (names as Fusion listed them), `sketches_before` and `sketches_after`, and `checked_at`, a timestamp with zone. The geometry estimate contract marks all five "Degrades", and each may be null. Its worked example, part PN-4471-B Rev 2 built in Fusion from the drawing, fills them in this way:

```yaml
document_integrity:
  result: clean
  bodies_before: []
  bodies_after: ["Bracket_Upper"]
  sketches_before: []
  sketches_after: ["Profile_Top", "Bore_Sketch"]
  checked_at: 2026-10-13T10:44:00-04:00
  detail: null
```